Connor maintains an internal billing service and keeps pasting details from his company's self-hosted GitHub into Claude Code by hand. He tried hooking up the GitHub MCP server so that Claude could reach the instance itself, without success.

The GitHub MCP server does not work with GitHub Enterprise Server (GHES) instances. The workaround, for a Claude Code session running on his own machine, is the `gh` CLI configured for the GHES host. Connor authenticates once, substituting his company's hostname:

```bash
gh auth login --hostname github.example.com
```

After that login, Claude can use `gh` commands in sessions on that machine, and the copying and pasting can stop. The workaround is specifically for sessions on the developer's own machine. GHES support in Claude Code is available for Team and Enterprise plans.